A user who wants Claude's answers to be formal, casual, concise, or detailed can create a response style and apply it, a feature called custom styles. Setting a preferred name, adjusting language settings, and letting Claude remember key details across sessions through memory are further ways to tailor Claude. All of these belong to Claude's personalization features.